A backend engineer on an Enterprise plan wrote a mod to change the credit line in his commits. It loads, yet every commit carries the usual text.

A mod is a plugin that runs code inside Claude Code. Because his session runs on `/login` credentials for an Enterprise plan, the built-in guard `sec-default@builtin` loads; a Team login, managed settings, or a `managed-mcp.json` file would load it too. By default the guard passes over a user's mod's hooks on several events, including:

- `attribution.text`: commit or pull request attribution
- `skill.prompt`: a skill's text as expanded for Claude
- `session.compact`: a compaction of the conversation
- `settings.read`: a read of settings, such as a mod's `$.settings.read` call
- `telemetry.log`: a record bound for an OpenTelemetry collector, passed over in v2.1.328 or later

His `attribution.text` hook runs if an administrator installs the mod as the organization's own.